Rania keeps a notes file of handy commands, and she filed the one for browsing Claude Code add-ons next to `git status` and `ls`, assuming it was another small program on her laptop. She wants to know where it actually belongs before she tries it.

The command she saved is `/plugin`, and it belongs inside Claude Code, not at the shell prompt. It is typed in a running Claude Code session, where it opens an interactive panel. No program named `/plugin` exists for the shell to run, so the session has to come first:

```shell
claude
```

Once the Claude Code prompt appears, she types:

```text
/plugin
```

The panel then opens in that session. Rania moves the entry in her notes under a heading for commands typed at the Claude Code prompt.